**Searching from inside code instead of through API round trips**

A research agent on the Messages API does not have to pass each search result and fetched page back through the API. Claude can write a Python program in the `code_execution` sandbox that calls `web_search` and `web_fetch` on its own and prints a summary, and that printed output is all the conversation receives. This arrangement is called programmatic tool calling, abbreviated PTC, and it underpins the agentic search harness that the Claude Cookbook published for `claude-sonnet-5-5` on June 25, 2026.